# Feature sorter: how Messages API features behave inside a batch

The Message Batches API runs Messages requests asynchronously in bulk. Its features fall into four groups when compared with the synchronous Messages API.

**Carried over.** Nearly all Messages API features work in batch requests, and so do most beta features.

**Left behind.** A short list is unsupported:

- `stream`
- `speed`
- `fallbacks`
- `server_timeout_minutes`
- `max_tokens: 0`
- async tools

A request builder shared between synchronous and batch code needs to omit these on the batch path.

**Carried over with a caveat.** Prompt caching, in which repeated content is marked with `cache_control`, is supported. Hits are provided on a best-effort basis only, because asynchronous requests may run at the same time and in any order. Putting identical `cache_control` blocks in every request of the batch raises the likelihood of a hit.

**Found only in batches.** Extended output, a beta feature enabled by the `output-300k-2026-03-24` header, works on the Message Batches API and nowhere else. It allows up to 300,000 output tokens for one long single-turn response: a book-length draft, technical documentation, an exhaustive extraction, a big code scaffold or a long reasoning chain. It needs a model with a batches ceiling in the output limits table. Claude Opus 5.6 and Claude Sonnet 5.6 fail beyond 128,000 output tokens even with the header, possibly with no visible error until the batch ends. The parameter to raise is `max_tokens`, which Java and PHP developers write as `maxTokens` and C# and Go developers write as `MaxTokens`.